**Why cosine similarity needs no extra step with Voyage AI**

Length 1 is the norm of a Voyage AI embedding, the vector that represents a text. Because the vectors arrive normalized, a developer who wants cosine similarity gets an identical result from a plain dot product. In Python, that operation is NumPy's `np.dot`, shown here on two `voyage-4` vectors:

```python
import numpy as np
import voyageai

vo = voyageai.Client()
texts = ["Sample text 1", "Sample text 2"]
result = vo.embed(texts, model="voyage-4", input_type="document")
print(np.dot(result.embeddings[0], result.embeddings[1]))
```

The printed number is both the dot product and the cosine similarity.